**New to co-browsing here. Our Zoom Cobrowse SDK sessions get shared by PIN, and I'd like to know which error numbers are about the PIN itself. Is there a short list?**

There are four, according to the zoom-cobrowse-sdk skill in the partner-built Zoom plugin of the anthropics/knowledge-work-plugins repository. Error 1006 is `SESSION_JOIN_PIN_NOT_FOUND`, 1008 is `SESSION_PIN_INVALID_FORMAT`, 1009 is `SESSION_START_PIN_REQUIRED` and 1010 is `SESSION_START_PIN_CONFLICT`. The names show where each belongs: 1006 refers to joining a session, 1009 and 1010 refer to starting one, and 1008 refers to the PIN's format. Although every one of these names begins with `SESSION_`, the skill lists them as PIN errors, separately from its session errors.